The commercial insurance example is the sample dialogue that demonstrates a guardrail in Anthropic's Acme Insurance chatbot, a Python project for the Claude API. A guardrail is a rule limiting what the assistant offers or says. In this entry of the `EXAMPLES` string, the customer (`H:`) asks for a product Acme lacks. The assistant (`A:`) politely says so, then steers the conversation to car and electric car insurance.

```text
<example 1>
H: Hi, do you offer commercial insurance for small businesses?

A: Ah! Unfortunately, we don't offer commercial insurance at this time.
However, we do provide a range of personal insurance products including car insurance and electric car insurance.
Would you like to know more about these offerings?
</example 1>
```